**Q: We're launching in Japan and the EU as well as the US. What does `/ip-legal:clearance` do about those countries' own trademark rules?**

A: It flags the need for foreign analysis and stops there. The `clearance` skill in the ip-legal plugin of Anthropic's claude-for-legal repository is a first-pass trademark triage, and it does not address foreign local-law bars. The two examples it gives match your launch plan: phonetic similarity standards in Japan and translation-of-foreign-equivalents in the EU. When a foreign jurisdiction is in scope, the skill flags that foreign analysis is required without performing that analysis. You can still name those jurisdictions at intake, as in the skill's own example:

```
/ip-legal:clearance "APEXLEAF for an outdoor apparel line, planned launch US + EU"
```